# Questions and Answers: URL Routing in the Zoom Plugin's iOS Virtual Agent Skill

**What is `virtual-agent/ios`?**
It is a skill in the Zoom plugin for Claude, a partner-built plugin kept in Anthropic's knowledge-work-plugins GitHub repository. Its subject is Zoom Virtual Agent iOS integration via WKWebView. URL routing policies are one of its four stated uses, alongside Swift/Objective-C script injection, message handlers and `support_handoff` relay.

**Is it marked as a skill that users invoke?**
No. Its front matter sets `user-invocable: false`. It declares five trigger phrases: "wkusercontentcontroller", "zoomCampaignSdk:ready ios", "support_handoff ios", "wkwebview zva" and "virtual agent ios".

**Where does the skill put the logic for URLs?**
Its integration model says the app handles URL behavior in navigation delegates.

**Which destinations can a link have?**
Three are named. A link can open in-app, it can open in `SFSafariViewController`, or it can go to the system browser.

**What is the status of the `openURL` command?**
The skill calls it deprecated. One of its hard guardrails reads: "Keep deprecated `openURL` command support as fallback only." An app may therefore retain support for the command, but only in a fallback role, while the integration model assigns URL behavior to navigation delegates.

**Where does the skill send readers for neighboring topics?**
It chains to `../SKILL.md` for product-level patterns and to `../../contact-center/ios/SKILL.md` for Contact Center mobile scope. It also points to Zoom's official documentation at https://developers.zoom.us/docs/virtual-agent/ios/.